A print-and-mail service lets an agent send postcard campaigns through a custom tool. The client crashes mid-job, reconnects, sees a call with no result, and runs it again. Customers receive the same postcard twice.

A missing result doesn't mean that the work never began. With a Claude Managed Agents session that uses async tools (beta, header `managed-agents-2026-04-01`), the client keeps its own record of the calls that it started. After reconnecting and filtering out calls that need no answer, it checks the rest against that record and doesn't start a recorded call again. If the mailing job is still going, the client sends the result when it has it. If the crash lost the work, the client sends an error result, a `user.custom_tool_result` event with `is_error` set to `true`, saying that the outcome is unknown.